**Q: First time setting up a user survey in Claude Enterprise. What are the steps?**

Surveys are in beta for Enterprise plans, and organizations using customer-managed encryption keys (CMEK) can't use them during the beta. To build one:

1. Open Analytics > Surveys.
2. Click "New survey" in the upper right corner.
3. Give the survey a name.
4. Pick the start date and the end date.
5. Select the audience, either all members or one or more groups.
6. Decide where it shows up: Cowork, Chat, or both.
7. Go over the questions, adding or removing any before launch.
8. Look at the preview and the estimated reach panel.
9. Schedule the survey, or save it as a draft if you aren't ready.